Kenji, a product designer, is puzzled. Claude Code says a plugin's dependency `is not installed`, yet a plugin with that very name is already loaded from his claude.ai account. The message includes this text:

```text
"<name>@synced" is loaded from your claude.ai account but meets a marketplace dependency only for other claude.ai plugins
```

The dependency names a marketplace, a catalog that Claude Code installs plugins from. A same-named plugin from the claude.ai account can meet such a dependency only for other claude.ai plugins. The plugin that declares the dependency here doesn't load from claude.ai, so Kenji's `@synced` copy doesn't count.

He fixes it by installing the dependency from its marketplace in his shell:

```shell
claude plugin install <dep>@<marketplace>
```

There is one consequence to expect: after this install, the marketplace copy loads instead of the claude.ai one.